**Thinking blocks and model switches on Claude Opus 5.6**

Thinking blocks, which hold a model's reasoning from earlier responses, behave differently across model switches depending on which model wrote them. Claude Opus 5.5's blocks carry over to several other models. Claude Opus 5.6's blocks don't carry over, so the API drops them from requests to other models. Keep sending the full history, because Claude Opus 5.6 can then read its own blocks if the conversation switches back to it.